**How many tools come with Replicant MCP? I remember it being a small set, maybe five or six.**

The count is higher than that. Replicant MCP, the Android MCP server listed as a plugin in the Claude marketplace, provides 14 tools. The six you remember may be the number of categories, since the 14 tools are spread across 6 of them. According to the plugin's own listing, the set is meant "for complete Android development automation." Among the 14 are gradle-build, adb-logcat, emulator-device and ui-capture, and together the tools cover building, testing, devices, emulators, UI interaction, screenshots and logs.